**Transcript view keys and `/scroll-speed` in Claude Code**

The transcript view received three navigation controls in Claude Code 2.1.139 (May 11, 2026):

- `?` showed the keyboard shortcuts.
- `{` and `}` jumped between user prompts.
- `v` toggled the shortcut panel.

`/scroll-speed` was a new command in that same version. It tuned the scroll speed of the mouse wheel and gave a live preview while you adjusted it.